Team and Enterprise plans kept Claude Sonnet 4.6 when Anthropic removed it from other plans in December 2026. Sonnet 4.6 is still available on these two plans, and that includes Claude Code. The removal reached only the Free, Pro, Max, and Ultra plans in the Claude model selector (December 8, 2026) and the Pro, Max, and Ultra plans in the Claude Code model list (December 17, 2026).